**Tracing who changed what**

Lena, an engineering manager, asked Claude in a Slack channel to fix a bug and update the matching ticket. She now wants to find those changes, but searching GitHub and the issue tracker for her own name turns up nothing.

In channel sessions, Claude Tag acts under its own service accounts and not as the person who asked. Lena should look in three places:

* **Slack:** posts come from the Claude app.
* **GitHub:** commits and pull requests show the Claude GitHub App, and each pull request links back to the Slack thread it came from.
* **Every other connected service:** actions appear in that service's audit log under the service account an admin provisioned.

The ticket update is therefore logged under the tracker's provisioned service account, and the pull request's link leads her back to the original conversation.